**Q: Someone hooked our Slack up to Claude. Is that logged anywhere I can query?**

Yes. The Claude Compliance API's activity feed, `GET /v1/compliance/activities`, records a `slack_workspace_claimed` activity when a Slack workspace or a Slack Enterprise Grid organization is connected to your organization for Claude in Slack. You can filter the feed down to that type:

```
GET /v1/compliance/activities?activity_types[]=slack_workspace_claimed
```

Each record carries a `slack_team_id` string and an `actor`. It also has an optional `scope` field, which is `workspace` when one Slack workspace was connected and `enterprise_grid` when the claim covers every workspace in an Enterprise Grid organization. Because `scope` is optional and may be null, your parser should tolerate records that have no value for it.